After prototyping a log-analysis agent on Anthropic's infrastructure, a developer at a game studio expects to maintain a second copy of its prompt and tool list for the version that will run commands on studio servers. Claude Managed Agents (beta) makes that copy unnecessary.

The model, prompt, and tools are set on the agent. The environment holds none of them; it determines where tools and code run. One agent definition therefore serves both a cloud environment, where Anthropic runs the sandbox, and a self-hosted sandbox, where the studio runs it. To move, the developer keeps the agent, creates a `self_hosted` environment, and references its ID in new sessions and deployments. A change of model or prompt is likewise made on the agent, whichever environment is in use.